**Our parent org has a lot of child organizations under it. Can I ask the Compliance API for activity from only a handful of them, and do I need the UUID or the org_ ID?**

Either form works. The `organization_ids[]` query parameter on `GET /v1/compliance/activities` narrows results to the organizations you name, and it accepts `org_...` IDs as well as organization UUIDs. One request can name up to 20 organizations. To find the IDs, call `GET /v1/compliance/organizations`.

Watch out for one thing when you use a key for the parent organization. Some sign-in, failed sign-in, sign-out and parent security-setting activities apply to several organizations, and the feed stores a copy for each one. A parent key never returns those copies, even when you filter by `organization_ids[]`.